Compaction at a token threshold on the Messages API summarizes a conversation once its prompt reaches a token count called the trigger. As tested on Claude Haiku 5.5, the trigger defaults to 150,000 tokens, and the lowest allowed value is 50,000 tokens. Anthropic's measurement on that model ran both of these values, along with a trigger of 90,000 tokens and a setting with no compaction.